**Keeping a display handle and forwarding options in a TypeScript driver**

A class that connects Claude's computer use tool to a real desktop has two jobs in its constructor: store whatever controls the screen, and forward the toolset's settings, such as `confirm`, to the SDK. In the Anthropic TypeScript SDK you do this by extending the beta class `BetaAbstractComputerToolset20260801` and calling `super(options)` with a `BetaComputerToolsetOptions` value. Here `Display` is your own wrapper, for example around a VNC client.

```typescript
class MyDesktop extends BetaAbstractComputerToolset20260801 {
  constructor(
    private display: Display,
    options: BetaComputerToolsetOptions = {}
  ) {
    super(options);
  }
}
```

Both SDK names come from `@anthropic-ai/sdk/helpers/beta/toolsets`, as do `BetaScreenshotResult`, `BetaComputerCursorPositionResult` and `BetaToolsetCallContext`.